Six repair estimates, each explained in plain language by Claude for a garage's customers, have been trial-scored. The outputs are scattered across a notebook and a few text files, and the garage owner needs something to open and read.

In the `/claude-api build-eval` workflow, these trial cases form a grading pilot, and a fixed layout turns them into a report. A flow directory, `.claude/hillclimb/<flow>/`, holds the eval's output, and the pilot goes in its `baseline/` folder:

```
.claude/hillclimb/<flow>/baseline/results.jsonl
.claude/hillclimb/<flow>/baseline/traces/<id>_rep0.json
```

Each pilot case becomes a row in `results.jsonl` and gets one trace file named after its id. This is the same shape that the full eval runner writes later. The developer then runs the report builder on the flow directory, which produces `report.html`, and gives that file to the owner for review.